Suppose two new values join the accepted list of a Claude project tag key, such as a cost code, and one old value is archived. The Compliance API's `GET /v1/compliance/activities` endpoint reports edits of that kind as counts:

```json
{
  "type": "claude_project_tag_key_values_updated",
  "claude_project_tag_key_id": "tkey_01Ab...",
  "added_count": 2,
  "archived_count": 1,
  "unarchived_count": 0
}
```

In this abridged record, `unarchived_count` would rise if archived values had been restored to the list. The activity type to watch for additions, archivals and restorations of accepted values is `claude_project_tag_key_values_updated`.